**Recognizing a good token exchange**

The developer of a news-digest mailer on AWS is writing a deployment smoke test. It trades the workload's signed identity token for Claude API access, and he needs to know what the test should check in the reply.

This trade is the Workload Identity Federation exchange, a POST to `https://api.anthropic.com/v1/oauth/token`. Two response fields mark success:

- `access_token`, whose value begins with `sk-ant-oat01-`
- `expires_in`, a number measured in seconds

His test can therefore assert that `access_token` has the `sk-ant-oat01-` prefix and that `expires_in` is present. If he computes an expiry time from it, he treats the number as seconds. The same two fields signal success on both AWS paths: a token from the STS `GetWebIdentityToken` API, or a service-account token that Kubernetes projects into an EKS pod.